A product manager at a workflow software company must decide which kind of AI agent project her roadmap should support first. She wants to see how buyers describe their own intentions.

The 2026 State of AI Agents Report asked respondents which option best described their plans for building AI agents over the next year. Multi-step processes within single departments was the most common answer, at 39%. Cross-functional projects drew 29% overall and 38% among enterprises, where it was the leading answer. Repetitive single-step tasks, such as data entry or basic customer queries, drew 16%. Autonomous agents for strategic initiatives requiring minimal human oversight drew 13%, and 3% did not plan to build or implement AI agents. Her priority therefore depends on her market: enterprises leaned toward cross-team work, while respondents overall favored single-department processes.